Aisha has added workflow instruction folders to her team's Model Context Protocol (MCP) server for data pipelines, yet the client she tests with never asks for them. Her server advertises its resources and says nothing more.

The missing piece is the capability declaration of the MCP Skills extension. A server that supports skills (directories with a `SKILL.md` file and optional supporting files) MUST declare two things in `server/discover`: the `resources` capability and the `io.modelcontextprotocol/skills` extension. This example uses protocol revision `2026-07-28` or later:

```json
{
  "capabilities": {
    "resources": {},
    "extensions": {
      "io.modelcontextprotocol/skills": {
        "directoryRead": true
      }
    }
  }
}
```

Clients issue `skills/list` and `skills/get` only after observing this declaration, so Aisha has to add the extension entry beside `resources`. The `directoryRead` setting is optional and signals support for `resources/directory/read`. Host support for the extension is still being implemented, so her client's coverage is also worth checking.